**So we switched our Claude API agent to streaming, and I've been checking the first events for the report of what context got cleared. I can't find it. Did streaming drop it?**

It is still delivered, just at the end. When you stream a request that uses context editing (the beta feature behind the `context-management-2025-06-27` header, which clears old tool results or thinking blocks on the server), the list of applied edits comes in the final `message_delta` event.

Read `context_management.applied_edits` from that event. In the sample below, the edit sits beside `delta` and `usage`:

```json
{
  "type": "message_delta",
  "delta": {"stop_reason": "end_turn", "stop_sequence": null},
  "usage": {"output_tokens": 1024},
  "context_management": {
    "applied_edits": [
      {
        "type": "clear_tool_uses_20250919",
        "cleared_tool_uses": 8,
        "cleared_input_tokens": 50000
      }
    ]
  }
}
```